**Q: I assumed the connector usage numbers were live and final. But asking for today gave me an error, and a number I pulled earlier this week has since shifted a little. Is something broken?**

Nothing is broken. Data from the Claude API's Get Connector Usage endpoint, `GET /v1/organizations/analytics/connectors`, is not real time. It is typically available with a 1-day lag, and the lag varies by query. When you request a date that is too recent, the error names the latest available day, so you can retry with that one.

The figures may also be revised by a few percent over the following days, which explains the shift you saw. The endpoint is for organizations on a Claude Enterprise plan and requires an API key with the `read:analytics` scope.